**How to download a full day of Claude Code usage with curl**

These steps use the Claude API's beta Claude Code Usage Report endpoint, which returns daily usage records for an organization's Claude Code users.

1. Choose the day. The `starting_at` query parameter is required and takes a UTC date in YYYY-MM-DD format. One request covers exactly that day, so a week of data means repeating the procedure for seven dates.

2. Send the first request. The `-G` flag makes curl place the `-d` value in the query string. The `anthropic-version` header is optional for this endpoint.

```bash
curl -G https://api.anthropic.com/v1/organizations/usage_report/claude_code \
    -H 'anthropic-version: 2026-10-21' \
    -H "Authorization: Bearer $ANTHROPIC_API_KEY" \
    -d 'starting_at=2026-07-01'
```

3. Set a page size if the default is too small. Without `limit`, a page holds 20 records. The parameter accepts values from 1 to 1000.

4. Read the response, a `BetaClaudeCodeUsageReport` object. The records are in `data`. When `has_more` is true, further records exist beyond this page, and `next_page` holds a cursor, which is an opaque token that marks where to continue.

5. Store the `next_page` value in a shell variable such as `NEXT_PAGE` and pass it back in the `page` query parameter:

```bash
curl -G https://api.anthropic.com/v1/organizations/usage_report/claude_code \
    -H 'anthropic-version: 2026-10-21' \
    -H "Authorization: Bearer $ANTHROPIC_API_KEY" \
    -d 'starting_at=2026-07-01' \
    -d 'limit=1000' \
    --data-urlencode "page=$NEXT_PAGE"
```

6. Repeat step 5 with each new cursor. The day is complete when `next_page` comes back as null, which means that no more pages are available.